`group.cost_type` and `group.token_type` are two related fields in rows from Get Cost By Dimension (`GET /v1/organizations/analytics/cost`), a beta Claude API endpoint. `cost_type` gives the cost component: `code_execution`, `session_usage`, `tokens`, or `web_search`. It is null when the row carries the combined total. `token_type` has a value only when `cost_type` is `tokens`, and that value is one of `cache_creation.ephemeral_1h_input_tokens`, `cache_creation.ephemeral_5m_input_tokens`, `cache_read_input_tokens`, `output_tokens`, or `uncached_input_tokens`. On any other row, `token_type` is null.